**Asking for quicker output**

Amara is building a live brainstorming tool for advertising teams, where words need to appear on screen quickly. She keeps one settings object for her requests and wants to know whether the quick-output setting can stay in it when she only measures a request's size.

It can. The Claude API's `POST /v1/messages/count_tokens` endpoint, which counts the tokens in a Message without creating it, has an optional `speed` parameter for the request's inference speed mode. It accepts `"standard"`, `"fast"` or null. The `"fast"` value enables high output-tokens-per-second inference, known as fast mode. The field sits at the top level of the body:

```json
"speed": "fast"
```

There is one condition to check. Some models require the `fast-mode-2026-02-01` beta header when `speed` is `"fast"`, so Amara looks up whether her model is among them and sends that header if it is.